**Q: My federation rule in the Claude API was created with no errors, so the setup must be valid. Why is token exchange being rejected?**

Successful creation doesn't prove that exchange will work, because workspace membership is not checked when a federation rule is created. Token exchange resolves a single enabled workspace per call, and it is rejected unless the rule's target service account is a member of that workspace. The service account is implicitly a member of the default workspace, so check its membership in any other workspace that you use.

The membership requirement covers rules enabled through `workspace_ids` or `applies_to_all_workspaces`. Rules that carry only the legacy `workspace_id` binding do not enforce it.